An engineer running a customer-support agent resends saved conversation history with each request. He wants to know exactly which pieces of that history were taken out before the model read the prompt.

In the beta Messages API (`POST /v1/messages`), he sends the header `anthropic-beta: thinking-binding-controls-2026-08-01` and reads the response's `input_transformations` array. Each entry of type `thinking_dropped` reports one block from the request's `messages` that was removed from the prompt instead of being shown to the model. The block is a `thinking`, `redacted_thinking` or `connector_text` block, and it was removed because it failed a binding check, such as the check on which model or conversation it came from.

```json
{"type": "thinking_dropped", "path": "messages.3.content.0", "reason": "prefix_binding_mismatch"}
```

The `path` gives the block's position in his request, and the `reason` names the check that removed it.